**Applications of the Claude memory tool beyond code review**

The Claude API memory tool (`memory_20250818`) lets Claude save files that persist between conversations, and it suits more than code review agents. Customer support agents can store user preferences and common issue resolutions. Research assistants can accumulate domain knowledge across sessions. Data analysis agents can remember dataset characteristics and the techniques that succeeded. The Claude Cookbook tutorial for Claude Sonnet 4.6, dated May 22, 2025, named these applications and described memory as a beta feature.